The founder of a small furniture brand wants pipeline, payment fees, product-level revenue and card spend side by side. None of those details lives in one place, and he asks what can be pulled beyond his accounting ledger.

The report-builder skill in Anthropic's Small Business plugin lists four more groups of sources. HubSpot supplies deals, stages, owners, close dates and pipeline value. PayPal, Square and Stripe supply settlements, fees, refunds and transaction detail. Shopify supplies orders, SKU-level revenue (revenue per individual product code) and fulfillment status. Ramp and Expensify supply card spend and expense detail. Both Ramp and Expensify are read sources in this skill, and Expensify is read-only search. Claude tries these sources at the same time as the ledger, in one parallel batch.